To call the Claude API from Java, for example to work with Claude Managed Agents (beta), add a build dependency through Maven or Gradle. With Maven, the entry has three separate fields:

```xml
<dependency>
    <groupId>com.anthropic</groupId>
    <artifactId>anthropic-java</artifactId>
    <version>3.27.0</version>
</dependency>
```

A Gradle build gets the same result from the line `implementation("com.anthropic:anthropic-java:3.27.0")`. Either form brings in version 3.27.0 of the Anthropic Java SDK, whose artifact is named `anthropic-java`.